A product engineer at an online music school built lessons on Zoom's UI Toolkit rather than a Custom UI, and now a teacher wants to capture a still picture during a session. He asks a colleague whether the Toolkit can do that. Per the Video SDK forum-questions reference in the Zoom plugin, from Anthropic's knowledge-work-plugins repository, capturing images or snapshots is one of three common UI Toolkit questions. The other two are retrieving errors and logs from the Toolkit and detecting screen sharing while using it. The reference's answer pattern has two steps. First, confirm the UI Toolkit version and the SDK version. Second, clarify which surfaces the Toolkit abstracts and what requires the underlying Zoom Video SDK APIs. His colleague starts by asking for both version numbers.